**Q: My job timed out and sent the same approval twice. I figured the second call would just return success, but it errored. Is something broken?**

Nothing is broken; a repeated approval is supposed to fail. In the Claude Enterprise Admin API (public beta, for Enterprise organizations with usage credits enabled), the endpoint `POST /v1/organizations/spend_limit_increase_requests/{spend_limit_increase_request_id}/approve` acts on pending requests. If the request was already approved or already denied, it returns 400 with this message:

```
spend limit increase request is already resolved
```

The message is the same for both outcomes, so it doesn't tell you whether your earlier call succeeded or the request was denied. To find out, fetch the request with `GET /v1/organizations/spend_limit_increase_requests/{spend_limit_increase_request_id}`, which needs the `read:spend_limits` scope, and read its `status`.